**Q: I'm new to all this. I copied some setup commands for Claude Code with Microsoft Foundry, `claude` starts up fine, but my very first prompt just keeps failing with connection errors over and over. Where should I look?**

Check the `ANTHROPIC_FOUNDRY_RESOURCE` environment variable. It must hold the actual name of the resource you created in the Microsoft Foundry portal, and repeated connection errors on the first prompt are the sign that it may still contain a placeholder. The Claude Code CLI connects to your Azure resource on the first prompt, which is why the failure appears at that point.

Run `/status` inside Claude Code to see your setup. The API provider line shows `Microsoft Foundry` along with the resource name or base URL you configured. If that name is not your real resource name, correct the variable.